A hotel group has one parent organization with three Claude Console organizations beneath it: housekeeping rosters, menu drafting and energy reports. The menu team wants extra safeguards for its tool, and the other two teams fear that activity recording will reach them through the shared parent.

Enterprise Frontier Safeguards (EFS), in beta on Claude Platform, turns on the Compliance API when its terms are accepted, and that API starts recording activity. The parent relationship doesn't carry it further. When a Claude Console organization with EFS has a parent organization, the Compliance API doesn't spread to the parent or to the other organizations under it.

A different connection does matter. Accepting the terms also turns on the Compliance API for any other eligible organization linked to the Verification Portal profile, so the teams should check those links separately.